A migration, an audit, or a bug hunt across an entire codebase can be carried out by Claude from beginning to end in one Claude Code session. Such a run may go on for hours and consumes more tokens than a typical session does. On the Claude Enterprise plan, a custom role grants or restricts this feature through the Claude Code dynamic workflows capability.